A thousand incoming requests can mean a thousand sessions in Claude Managed Agents, yet they do not call for a thousand agents. An agent persists after it is created, so a Go application creates it one time, records the returned ID and reuses that ID whenever it starts a session with `sessions.New`. The call that must not be repeated per request is `agents.New`, spelled `client.Beta.Agents.New` in the Anthropic Go SDK. A production system places it in its setup stage.